**How do I pull the roles defined in one of our Claude Enterprise organizations?**

Use List Compliance Roles in the Compliance API, `GET /v1/compliance/organizations/{org_uuid}/roles`, which returns a paginated list of the roles defined on that organization:

```bash
curl --fail-with-body -sS \
  "https://api.anthropic.com/v1/compliance/organizations/91012d09-e48b-438e-a489-1bebfd8fa6f9/roles" \
  -H "x-api-key: $ANTHROPIC_COMPLIANCE_ACCESS_KEY" \
  -H "anthropic-version: 2026-10-21"
```

Records include `id` (for example `rbac_role_01N2pQrS8tUvWxYz5AbCdEfGh`), `name`, `description`, `created_at` and `updated_at`. The list takes the same `limit` and `page` parameters as the organization users endpoint. When you already have an ID, Get Compliance Role returns that single role. Both calls need a Compliance Access Key with the `read:compliance_org_data` scope.